Repeated runs of an unchanged Claude-powered customs-form helper give eval scores that wobble by a few points. The next fix on its developer's list addresses one rare case, so even a perfect outcome would move the score by less than that wobble.

That random variation is the eval's noise floor. In eval hill-climbing, where a Claude app is changed and re-scored on a fixed eval each round, a change whose best possible gain sits inside the noise floor is too small to see. Whether it is kept or reverted comes down mostly to chance. A string of such changes is worse still, because each consumes a full eval pass and none teaches anything.

Before launching a round, he estimates the best-case gain of the change and compares it with the noise floor. The rare-case fix fails that comparison, so he spends the pass on a change large enough to register.